Your server's console, in self-hosted Claude Managed Agents, is a webpage found at the address of the server that you run. People use it to create agents and to run sessions. Signing in goes through your identity provider. It gives people a way in through a browser, while your own code and scripts reach the same server with the SDK or the `ant` CLI.